Checking her logs, an IT manager at a consulting firm notices that one laptop has stopped requesting its Claude Desktop settings from the firm's configuration service. The MDM (mobile device management) profile is still installed. The consultant says he signed in to a client's organization in the app last week.

The firm's service is a bootstrap server, and this behavior is expected. On a device whose MDM profile carries the bootstrap keys, a user who signs in to any organization that uses the Enterprise Admin Console can move the device to that organization's configuration. Claude Desktop then stops contacting the bootstrap server.

Deploying `bootstrapUrl` by MDM doesn't block this move. To prevent it, she restricts the device to a single deployment mode, Claude Desktop on 3P, in the MDM profile itself.